**Q: Our team just got Claude Tag. I could DM it or ask in our team channel. Which should I pick for a normal work request?**

Ask in the public channel when you want Claude to use your team's tools on work that other people can see, correct, and continue. That describes most shared work: a colleague can pick up the thread after you, fix a wrong assumption, or carry the task forward.

There is a second reason to lean toward the public channel. What Claude learns there helps everyone in that channel. So when a request would fit in more than one place, choose the public channel. The exceptions are restricted information, which belongs in a private channel, and work only you should see, which belongs in a DM.